The finance sheet for a genealogy site's family-story writer estimates savings by multiplying last month's Claude Opus 4.6 token count by the Claude Opus 5.6 price. That estimate may be too optimistic. Claude Opus 5.6 does cost less per token than Claude Opus 4.6, but the same text can take more tokens, so old counts don't transfer directly.

The site's Messages API requests need edits as well. They currently cap reasoning at a fixed number of tokens and raise randomness for livelier prose. Claude Opus 5.6 rejects thinking budgets and sampling parameters, so the cap goes, along with `temperature`, `top_p`, and `top_k`. Thinking is always on: omit `thinking` or set its type to `"adaptive"`, and lower the effort level for less of it.

These are among several changes, and the migration checklist for Claude Opus 4.6 lists what else to handle.